# Decision guide: which code execution result shape are you holding?

The beta Messages API of the Claude API (`POST /v1/messages`) defines three similar success shapes for code that ran on the server. Use these questions to tell them apart when you read or assemble input blocks.

**1. What is the outer block's `type`?** It is `bash_code_execution_tool_result` for bash results and `code_execution_tool_result` for the code execution tool's results. Either way, `content` and `tool_use_id` are mandatory and `cache_control` is optional.

**2. If it is the bash block, did the call succeed?** A success is a `bash_code_execution_result`. Expect `stdout`, `stderr`, a number in `return_code`, and an inner `content` array whose entries have the type `bash_code_execution_output` and a `file_id`.

**3. If it is `code_execution_tool_result`, what is the inner `type`?** There are three possibilities.

- A `code_execution_result` has readable `stdout`, along with `stderr`, a numeric `return_code` and `code_execution_output` entries that each have a `file_id`.
- An `encrypted_code_execution_result` reports the output and exit code of Python code that Claude ran with the code execution tool, and it is sent back in a later request. Standard output is in encrypted form under `encrypted_stdout`, and no `stdout` field exists. It still has `stderr`, `return_code` and the same file entries.
- A `code_execution_tool_result_error` has an `error_code` of `invalid_tool_input`, `unavailable`, `too_many_requests` or `execution_time_exceeded`.

| Inner `type` | Standard output field | File entry `type` |
|---|---|---|
| `code_execution_result` | `stdout` | `code_execution_output` |
| `encrypted_code_execution_result` | `encrypted_stdout` | `code_execution_output` |
| `bash_code_execution_result` | `stdout` | `bash_code_execution_output` |

The file entry type follows the outer block, so bash results use the `bash_` prefix and both variants of `code_execution_tool_result` do not.